# Troubleshooting: an artifact template doesn't work from Claude Code

**Background.** Artifact templates on a claude.ai account, including Claude Design for visual designs and Claude Docs for documents that others read and edit, can be used from Claude Code. Some accounts also include Sheets, Whiteboards, or Data.

**Symptom.** You ask for a template, or run `/design`, and can't start from it.

**First step.** Ask Claude to list the artifact templates available to you. The answer shows which ones this session has. Then check each requirement below.

1. **Artifacts aren't available in the session.** Templates depend on artifacts, the live pages Claude Code publishes to claude.ai. They are offered on Pro, Max, Ultra, Team, and Enterprise plans.
2. **The organization has the template off.** This applies to Team and Enterprise plans. Ask an Owner to turn it on under **Organization settings > Artifacts** on claude.ai.
3. **Your role lacks the template.** On Enterprise plans with custom roles, the role assigned to you has to include it, in addition to the organization-level setting.
4. **The Claude Docs connector is off.** Claude writes the content of both Docs and Sheets through this connector, so turning it off affects spreadsheets as well as documents. Turn it back on before you retry. When it is connected, `/mcp` lists it as `claude.ai Claude Docs`.
5. **Claude Code is too old for `/design`.** Starting the Design template with that command takes v2.1.265 or later.

**Confirming the fix for `/design`.** Run the command with a brief that names what you want drawn:

```text
/design a settings screen for a mobile banking app
```

Claude should draft artboards on a single canvas and publish that canvas as a Claude Design artifact.